# Questions and answers: Claude Code workflow setups in anthropics/claude-code-playground

**What is kept in `claude-code/workflows/`?**
This directory of the GitHub repository anthropics/claude-code-playground holds personal Claude Code setups described end to end. Each entry covers one person or one workflow and shows how the pieces are used together for real work.

**Which pieces does an entry bring together?**
Six are named: `CLAUDE.md`, settings, hooks, skills, subagents and habits.

**How are the entries divided up?**
The unit is the folder. Each person or workflow gets one, with `workflows/<name>/` as the example path, where `<name>` is a placeholder.

**Do the folders share a format?**
They do. All entries follow the template that the repository keeps in `_template/README.md`.

**Should a reader be able to try a setup without hunting elsewhere?**
That is the stated expectation. An entry should be runnable from its folder alone, and where it falls short of that, it should at least be reproducible from the same folder.

**Are these setups recommended configurations?**
No. Like the rest of the Claude Code setups in the repository, they are personal and shared as-is, and they are explicitly not recommendations.

**Where does someone look for just one kind of configuration?**
Sibling directories under `claude-code/` cover that case: `hooks/` has hook examples, `claude-md/` has real `CLAUDE.md` files with commentary, and `settings/` has `settings.json` examples.